# Member briefing: "on my computer" is not the same as local mode

Members of a Claude Enterprise organization with the HIPAA configuration applied should know where the Business Associate Agreement (BAA) with Anthropic reaches. The configuration is an organization setting, and what it brings under the BAA is Claude Code (local mode) and Cowork (local mode). That term names three places on a member's own computer: the terminal and the Code tab of Claude Desktop for Claude Code, and Claude Desktop for Cowork.

**The terminal has conditions.** Anyone whose seat includes Claude Code can use it there. Coverage applies when the sign-in uses the member's Claude Enterprise account and the connection goes straight to Anthropic rather than through a cloud provider or gateway.

**Editor extensions are outside the definition.** The Claude Code extensions for VS Code and JetBrains run on the same computer, and their sessions get the HIPAA configuration. The BAA still doesn't cover them, since local mode for Claude Code includes only the terminal and the Code tab.

**Some uncovered features work without anyone enabling them.** The two extensions and local MCP servers are examples. Protected health information (PHI) must be kept out of any feature that is Available but Not covered, and Owners should tell members so.

**A local session can't be reached remotely.** Claude Code Remote Control, which picks up a local session from a phone or browser, is not available. Neither are session sharing links, Dispatch (Cowork's agent for background tasks) or Computer access, through which cloud sessions and cloud scheduled tasks would use a linked computer's files, apps and browser.